# Design note: how `server.json` and Server Card relate

**Context.** The official Model Context Protocol (MCP) Registry describes servers with `server.json`, a standardized format that covers four things about an MCP server: its identity, its packages, its runtime configuration, and its capabilities. A second format, Server Card, overlaps with it.

**Ownership.** The two formats have different owners. The `server.json` schema belongs to the MCP Registry Working Group, which also owns the registry service, the registry API specification, and the sub-registry ecosystem that further distributes server metadata. The Server Card format and its discovery mechanism belong to the Server Card Working Group.

**Relationship.** Server Card is meant to remain a coherent subset of `server.json`. The Registry Working Group coordinates the schema with the Server Card Working Group toward that end, and its role with respect to Server Card stops at this alignment.

**Why alignment matters.** According to the Registry Working Group's charter, the registry will expose Server Cards plus local package-related metadata for published entries. The two formats must therefore stay aligned, and tight coordination between the groups is required to avoid schema divergence.

**Status.** When the charter was last updated on 2026-07-30, Server Card / `server.json` alignment was listed as In Progress, with a target of Q2 2026. Registry API v1 GA (general availability) was less advanced at that point: it was at the Ideating stage and had no target date.